**Q: Can two Claude Code subagents message each other while they work?**

No. A subagent is an isolated Claude instance with its own context window, and it reports back to the main conversation but can't talk to other subagents. When a task needs agents to communicate, Anthropic's April 7, 2026 subagents guide recommends agent teams. With agent teams, the coordination happens across separate sessions, whereas ordinary subagents work within one session, and that difference makes agent teams heavier and more expensive. The guide counts work that needs agents to coordinate with each other among the cases where plain subagents are the wrong fit, and it points to the Claude Code agent teams docs for more guidance on choosing between the two.